**Q: I've built a few Claude Code plugins, and my instinct is to keep the config small and have things behave sensibly even if nobody ever creates the settings file. Does the official guidance agree?**

Yes. The plugin-settings skill in the plugin-dev toolkit (anthropics/claude-plugins-official) advises keeping settings simple and providing good defaults for when the `.claude/plugin-name.local.md` file doesn't exist. Its example assigns default values when the file is missing and reads from the file otherwise, with `STATE_FILE` holding the settings path:

```bash
if [[ ! -f "$STATE_FILE" ]]; then
  # Use defaults
  ENABLED=true
  MODE=standard
else
  # Read from file
  # ...
fi
```

Defaults also appear in the first step of the skill's workflow for adding settings, where you design the schema by choosing fields, types and defaults.